**Can Claude Code do a model upgrade for me, or is it all hand edits? Our app uses Google-managed Claude.**

Claude Code can handle the migration of your code to a newer Claude model. Give it this command:

```text
/claude-api migrate this project to the latest Claude Opus model
```

Since you're on Claude Models on Google Cloud (Google managed), check two platform conditions for the model you land on. Regional endpoints such as `"us-east5"` serve only Claude Sonnet 4.6 and earlier models, so a newer model needs the `"global"`, `"us"` or `"eu"` region value. If the target is Claude Opus 5.6 (`claude-opus-5-6`), the project also needs data sharing turned on or zero data retention approved for that model; without either, requests return a 403 error.